**`! <command>` in `claude agents`**

`! <command>` is an input form that Claude Code 2.1.154 added to `claude agents`, the agents view. Typing it runs a shell command as a background session, and the user can attach to that session and detach from it. The release offered the same feature as a command-line invocation:

```bash
claude --bg --exec '<command>'
```